A ceramics instructor opens her page on Claude and finds the message "Anthropic has turned off your profile for now." She believes a link in her profile caused it and has already dealt with that.

The message means Anthropic has turned off her Claude profile, a beta feature on Ultra plans. Anthropic may email people when this happens. If she has fixed the problem, or thinks Anthropic made a mistake, she can reply to that email and explain, or contact support. Should Anthropic lift the restriction, her profile stays private until she makes it public again herself.

Support is also the place to go for a mistake she made in her own username, such as a typo, although Anthropic can't promise a change.